After a full afternoon designing a caching layer with her coding assistant, a backend developer wants an honest critique of it. She suspects the assistant now shares her assumptions, yet she doesn't want to throw away the discussion.

Anthropic's guide to Claude Code suggests a subagent, an isolated Claude instance with its own context window. A subagent doesn't inherit the assumptions, context or blind spots of the primary conversation, so the guide says its feedback is cleaner and more objective. The `/clear` command also resets context and conversation history and gives a similarly unbiased slate, but the history is lost entirely. A subagent achieves the same fresh perspective while the main conversation stays intact. She can request it with the guide's wording: "Use a subagent that does not see our previous discussion".